Deleting a Claude Compliance API key is final and forces a replacement, but a key that was only disabled can return to service. For a Console Admin API key, use the Admin keys page at `platform.claude.com/keys/admin-keys` in the Claude Console. For a Compliance Access Key, open **Organization settings**, then **API**, in claude.ai (`claude.ai/admin-settings/api-access`). Cross-organization keys under Centralized Management go to a parent organization owner instead. Disabled and deleted keys share one 401 message, `API key has been deactivated.`